**When I fetch a Plugin version, does the response include any scan result? Which fields should I read?**

An example response from the Plugins API's Get Plugin Version endpoint (`GET /v1/organizations/plugins/{plugin_id}/versions/{version}`) includes a `content_scan` object with three fields: `status`, `assessment` and `reason`. In that example, `status` is `"completed"`, `assessment` is `"warn"`, and `reason` is `"credential_exposure"`. Those are sample values from one response. The endpoint is available to Claude Enterprise organizations only, and not to those with HIPAA readiness enabled.

```json
{
  "content_scan": {
    "assessment": "warn",
    "reason": "credential_exposure",
    "status": "completed"
  }
}
```